Cache reads lower the per-token cost of a Claude Managed Agents (beta) session, and consecutive turns get that benefit when they land within the lifetime of the cache entries. By default that lifetime, the TTL or time to live, is 5 minutes. To see how many cache-creation tokens the session has used for each lifetime, read `ephemeral_5m_input_tokens` and `ephemeral_1h_input_tokens` inside the session's `usage.cache_creation`.